**Q: Search tool barely gets called. Claude Fable 5.1, effort `low`. Must I pay for higher effort on the entire chat?**

Not necessarily. What you see matches a known difference: at `low` effort, Claude Fable 5.1 is less likely than Claude Fable 5 to call a search or retrieval tool, and it more often answers from memory.

Effort can be changed mid-conversation, so in some cases the simplest fix is to raise it only for the affected turns, the ones where a lookup matters, and leave the remaining turns at `low`. That won't suit every case. The other option is a system prompt nudge toward verification, telling the model that recognizing a name isn't the same as knowing its current state.